# Briefing: Prerequisites and Known Pitfalls for Anthropic's mcp-tunnels Plugin

**Subject.** The mcp-tunnels plugin's `/create-docker-mcp-tunnel` command builds a Docker stack that lets Claude reach an MCP server inside a private network.

**What must be in place.** The machine needs Docker, Docker Compose and OpenSSL at version 1.1.1 or newer. The person running the command needs a Claude Console role that can manage MCP tunnels. The network must allow outbound traffic to `api.anthropic.com:443` and to the tunnel edge on 7844 TCP/UDP; no inbound port is opened.

**What the command checks.** Its first step, preflight, tests for Docker, Docker Compose, OpenSSL and outbound connectivity. OpenSSL is used later, in the certificates step, to produce a certificate authority (CA) and a server certificate with the exact extensions the tunnel requires.

**What runs.** Two containers carry the traffic. The mcp-proxy container, Anthropic's proxy, routes by hostname, validates upstream IPs and terminates inner TLS with a certificate under the user's control. The cloudflared container is the tunnel agent: it shares the proxy's network namespace and makes an outbound-only connection to the Anthropic tunnel edge.

**What tends to go wrong.** The command carries a troubleshooting matrix with five topics:

- TLS handshake failures
- the gotcha that `routes` must be a map
- the `tls.key` permission issue
- the trap that config is not hot-reloaded
- upstream IP validation

**Upkeep.** The command also covers the operational basics of token rotation and certificate renewal.